**A small number that is not a user ID**

A reporting analyst spots a short numeric field on traces from Claude for PowerPoint and starts using it as a key for individual employees. Two colleagues turn out to share the value 17.

The field is `user.bucket`, which Claude for M365 sends to a custom OpenTelemetry collector for approximate counts of users. The add-in computes it from a SHA-256 hash of the user's email, producing a whole number from 0 to 29. The same email address always gives the same number, different users can share one, and the email cannot be worked out from it. To identify a person, the analyst needs `user.email` or `user.account_uuid` instead.

`user.bucket` is sent with a Claude account sign-in, a Claude for Government sign-in, or a sign-in through the Enterprise Admin Console.